How quickly can your agent get back up to speed when a fresh session opens? For Claude agents whose work stretches over more than one session, that speed depends on how the saved state is built, so it pays to shape those artifacts for rapid recovery at session start. Claude Platform has a concrete example to follow, known as the memory tool's multisession pattern.